**Which result message has the real total?**

*I've always treated a Claude Agent SDK `query()` as producing exactly one result, and I ignore cost on failures. Now I sometimes see two results, and once the last one said zero.*

A call can yield several result messages. Streaming input mode emits one per user turn, and in single message input mode, background work still running after the final turn can add another. Each carries the call's running total, so keep the last nonzero `total_cost_usd`. Don't skip failures either, because error results include the field just as success results do. The zero you saw fits a session crash, whose final result may have the value zeroed. In streaming input mode, `/clear`, `/reset`, and `/new` restart the totals, so add the last result before each reset to the final one.